A graduate student automates her literature summaries with a TypeScript program and is choosing an individual Claude subscription. She wants to compare how much scripted use each tier includes every month.

The number to compare is the monthly Agent SDK credit, which covers Claude Agent SDK usage in a user's own Python or TypeScript projects and is available starting June 15, 2026. The individual plans offer these amounts:

| Plan | Monthly credit |
|---|---|
| Pro | $20 |
| Max 5x | $100 |
| Max 20x | $200 |

If she picks Pro, she has $20 per billing cycle for her program. Max 5x raises that to $100, and Max 20x to $200. She claims the credit once through her Claude account, and it doesn't apply to Claude chat or interactive Claude Code.